During an on-call shift at a language school, a site reliability engineer finds that lesson recordings have stopped being transcribed. She first suspects the network. The logged response from Zoom Scribe, Zoom's file transcription service, reads:

```json
{"code":124,"message":"Invalid Access token"}
```

The Scribe troubleshooting guide ("Common Drift and Breaks") in the partner-built Zoom plugin of anthropics/knowledge-work-plugins says this response should be treated as a real upstream auth failure, not a transport problem. Investigating the network would therefore be the wrong direction.

For Scribe authentication failures, the guide names three things to check: the `iss` value in the JWT, the token's `exp` window, and the current credential labels in the portal. These checks match causes that the guide lists, such as an expired JWT or the wrong credential pair from the portal. She starts with those three.